Jun maintains a repository called `team-catalog` that lists his studio's Claude Code plugins. He wrote the relative paths to each plugin as if they started from the folder that holds the catalog file, and they point to the wrong place.

The cause is how Claude Code defines the marketplace root. The marketplace file is saved at `.claude-plugin/marketplace.json` in the marketplace's directory, and the directory that contains `.claude-plugin/` is the root:

```text
team-catalog/            <- marketplace root
  .claude-plugin/
    marketplace.json
```

A plugin source is the value in each plugin entry that says where Claude Code fetches the plugin. Every relative plugin source resolves from the marketplace root, not from `.claude-plugin/`. Jun rewrites his relative paths so that they start from `team-catalog/`, one level above the folder that holds the file.